# Questions and answers: does this data reach Anthropic? (Claude Desktop with the Enterprise Admin Console)

**Our models run through a cloud provider. Does that mean Anthropic never handles a prompt?**
Not necessarily, because the answer varies by provider. Prompts, model responses, and tool inputs and outputs go to your inference provider, the service that answers the app's model requests. With Claude Platform on AWS and with Claude Models on Google Cloud (Anthropic managed), conversations are sent to Anthropic. With Microsoft Foundry, the Claude models are operated by Anthropic, which handles conversation data as an independent processor for Microsoft.

**Where do tool calls go?**
They go to the connectors that you configure.

**Is any connector hosted by Anthropic?**
The remote Microsoft 365 connector is. When you configure it, the inputs and outputs of its tools pass through Anthropic's infrastructure.

**We set up an OpenTelemetry collector. Does Anthropic get a copy of the export?**
No. Your collector is the only destination, and Anthropic stores none of the export.

**Does Anthropic keep the Claude Desktop configuration that we save?**
Yes. Both the organization-wide configuration and each per-group configuration are stored by Anthropic, which delivers them to users' apps.

**Can we put a secret in a request header value?**
You shouldn't. Each header value that you save is included in the stored configuration. The configuration has no field intended for a credential, apart from the client secret of a Google Desktop-app OAuth client.